**Q: Does Anthropic's plugin repository have anything on Zoom Video SDK callbacks that never fire on Windows?**

Yes. The GitHub repository anthropics/knowledge-work-plugins contains the Zoom plugin in its `partner-built/zoom-plugin` directory. It is a Claude plugin for planning, building and debugging Zoom integrations. Its `video-sdk` skill includes a Windows troubleshooting guide, `windows-message-loop.md`, found at `partner-built/zoom-plugin/skills/video-sdk/windows/troubleshooting/windows-message-loop.md`. That guide is devoted to why Zoom Video SDK callbacks, such as `onSessionJoin` and `onUserJoin`, don't fire. It explains how the SDK delivers events through Windows messaging, gives fixes for console and GUI applications, lists three common mistakes, and offers a diagnostic checklist and a minimal working example in C++.